At a web hosting reseller, an agent tidies up customers' servers. Before it wipes an old site, it calls a small tool that the developer built, which posts "OK to delete?" in the team chat. The developer regards that chat question as the lock on deletion.

With async tools in Claude Managed Agents (beta, header `managed-agents-2026-04-01`), where the agent calls tools from scripts, that question locks nothing. A custom tool that asks a person for approval doesn't stop the agent's other work, so the deleting call can run while the question is unanswered.

The approval belongs on the action itself. One option is to set `always_ask` on the tool that performs the deletion, so that the call doesn't start until it is allowed. The other is to check the approval in the reseller's own code that performs the deletion. A custom deletion tool has to be held in the client until it is allowed.